**What a Claude skill is**

A skill is a set of written instructions for Claude. It can optionally include scripts and reference files alongside those instructions. Claude loads a skill when the task you give it calls for that skill, so a weekly-report skill comes into play when your request needs it. Skills teach Claude to do a task the way you or your team does it.